An operations lead at a freight-tracking company notices that summaries vanish from her Amazon S3 bucket after four weeks, although she left the expiry setting at about 7 years. She suspects a faulty script.

This is how customer-owned storage behaves in Enterprise Frontier Safeguards (EFS), a beta offering on Claude Platform that stores data in a bucket in your own cloud account. The setup file's `ReviewExpiryDays` value (`review_expiry_days` in Terraform) sets how many days Safety Case files and your team's responses last, and hers is the default of 2,555. Summaries follow an extra rule: a summary expires after 28 days whenever that comes sooner than the configured number. Raising `ReviewExpiryDays`, even to its maximum of 9,999, leaves a summary's 28-day limit in place. With a value below 28, the configured number is the sooner one.